**Why an MCP server's authentication URL never opens**

If an MCP server asks for browser-based authentication in Claude Code and neither a dialog nor the URL shows up, a hook may have answered the request first. These requests are URL-mode elicitations, identified by `"mode": "url"` in the hook input. Once a hook replies to one with `"action": "accept"`, Claude Code bypasses the dialog and the link is never opened. The place to check is any Elicitation hook whose matcher fits that MCP server's name.